**Q: I'm building my first Cowork plugin and want something to run automatically before Claude writes a file. How is the hooks file laid out?**

Hooks go in `hooks/hooks.json`. The component-schemas reference of the create-cowork-plugin skill (in the cowork-plugin-management plugin of Anthropic's knowledge-work-plugins repository) shows a JSON object keyed by event name. Each event holds an array of entries, and each entry has a `matcher` string and a `hooks` array. In its example, a `PreToolUse` entry matching `"Write|Edit"` runs a prompt hook with timeout 30 that checks file writes against project coding standards. A `SessionStart` entry with an empty matcher runs a command hook with timeout 10.

```json
{
  "PreToolUse": [
    {
      "matcher": "Write|Edit",
      "hooks": [
        {
          "type": "prompt",
          "prompt": "Check that this file write follows project coding standards. If it violates standards, explain why and block.",
          "timeout": 30
        }
      ]
    }
  ],
  "SessionStart": [
    {
      "matcher": "",
      "hooks": [
        {
          "type": "command",
          "command": "cat ${CLAUDE_PLUGIN_ROOT}/context/project-context.md",
          "timeout": 10
        }
      ]
    }
  ]
}
```